A freelancer is automating job-board submissions for a client and wants Claude to attach a résumé to web forms. Her plan is to switch on attachments and let the model name whichever file it needs.

The tool for this is `file_upload`, a member of the beta browser toolset (`browser_toolset_20260801`) in the Anthropic TypeScript SDK. It carries a specific risk: it lets the page that the model is browsing read files from the browser host, and pages can steer the model's actions.

She has two safe choices. She can leave `file_upload` off, which is its default. Or she can enable it through `configs` and pass a `filePolicy`, such as the SDK's `BetaNodeFilePolicy`, which the SDK runs on each `file_upload` call before it reaches her driver, the subclass that controls the browser. With no `filePolicy`, uploads are refused. Enabling `file_upload` also requires a `confirm` function.